Redirects stop OpenTelemetry span delivery from the Claude API, because the API never follows them to the next URL. A destination therefore needs the endpoint's final address. When the configured URL redirects, the API disables the destination and drops its spans while it stays disabled, and those spans aren't sent later. The error that names this case is "Redirect (status 3xx)", and the remedy is to swap in the redirect's target URL.